**The 75 seconds before a deferred drain in Claude Code**

At defaults, 75 seconds pass between the end of the `n` minutes set by `--defer-shutdown-max-min <n>` and the moment a Claude Code self-hosted runner drains its leftover sessions. Setting `--drain-wait-sec` above 60 replaces that figure with the wait plus 15 seconds, so `--drain-wait-sec 120` gives 135 seconds. Sessions drained at the end are requeued by the control plane to another runner immediately. This interval is called the post-release grace. It applies on Claude Code v2.1.238 or later, within the Team and Enterprise public beta of self-hosted environments.